**Writing a metrics prompt for Claude in Chrome**

A Claude in Chrome prompt for pulling metrics should say which metrics matter and which tools they come from. It can also state the output format. One example asks Amplitude for weekly active users (WAU) over the past 4 weeks, new signups this week versus last week, and Day 1, Day 7 and Day 30 retention. From Mixpanel it requests feature adoption, onboarding conversion and the top 5 events by volume. It ends with "Format as a summary I can paste into our weekly product update." The extension is available to all paid plan users.